**Preview sandbox isolation in Claude Design**

Preview sandbox isolation is how Claude Design contains the code in project previews. Each preview runs inside a sandboxed iframe (an embedded, restricted browser frame) on a separate content domain that Anthropic operates. The sandboxed iframes help every project preview stay in its own space, apart from the others. Code in a preview can't reach the user's Claude account, their login, or the editor.